**Q: `claude --version` prints a version, so I assume it installed, but something's clearly off. Is there any built-in way to have Claude Code check itself?**

There is. When `claude --version` works but something else is wrong with Claude Code, run this in your shell:

```bash
claude doctor
```

It produces an automated diagnostic report. On macOS, for example, the report can include a warning that starts with `macOS Keychain is not writable`, which tells you that Claude Code can't store credentials in the login Keychain. If the report doesn't lead you to a fix, check known issues at https://github.com/anthropics/claude-code/issues, or use `/feedback` inside Claude Code if you can start a session.